Rust Analyzer LSP, a plugin for Claude Code, is built on rust-analyzer, the official Rust language server. According to the plugin's marketplace listing, this is the same rust-analyzer engine that VS Code, Vim, Emacs, and other major editors use. The plugin brings that shared engine's code intelligence and analysis to Rust projects in Claude Code.